Kwame maintains a nightly job that snapshots his fintech startup's configuration into a database. He wants to add the settings of a trusted identity provider and must name the columns before he writes the parser.

The Claude API's beta Get Federation Issuer endpoint, `GET /v1/organizations/federation_issuers/{federation_issuer_id}`, supplies them in a `BetaFederationIssuer` object, the record of a registered external OIDC identity provider. Its `type` is `"federation_issuer"`. The object includes `id`, `name`, `issuer_url`, `jwks`, `check_jti`, `max_jwt_lifetime_seconds`, `jwks_polling_disabled_at` and `poll_status`.

Sample values help Kwame choose column types: `check_jti` appears as `true`, `max_jwt_lifetime_seconds` as the number `0`, and `jwks_polling_disabled_at` as a timestamp such as `"2019-12-27T18:11:19.117Z"`. Both `jwks` and `poll_status` are nested objects. His job must authenticate with an OAuth access token that has the `org:admin` scope, because the endpoint does not accept Admin API keys.